Stage times, travel riders and sound-check slots pile up in the transcript of a music-festival scheduling agent, so its Python code periodically condenses old messages. The developer wants the overall token allowance to survive each condensation.

Task budgets, in beta on the Claude API, handle this with the `remaining` field, which tells the server where Claude's advisory countdown should resume:

```python
client = anthropic.Anthropic()

tokens_spent_so_far = 45000  # tracked client-side

with client.beta.messages.stream(
    model="claude-opus-5-6",
    max_tokens=128000,
    output_config={
        "effort": "high",
        "task_budget": {
            "type": "tokens",
            "total": 128000,
            "remaining": 128000 - tokens_spent_so_far,
        },
    },
    messages=compacted_messages,  # the rewritten history
    betas=["task-budgets-2026-03-13"],
) as stream:
    response = stream.get_final_message()
```

`tokens_spent_so_far` is the application's own figure, since responses carry no remaining-budget field. It covers only messages already removed from the history. Whatever is still in `compacted_messages`, the added summary included, stays out because the server counts it. Update the figure only when the history is replaced again.